**Switching a Messages request to streaming with `"stream": true`**

`"stream": true` changes how the Claude Messages API delivers its answer. It goes in the same request that creates the Message, next to `model`, `max_tokens` and `messages`. With it set, the API does not hold the response back until it is complete. It sends the output incrementally as server-sent events (SSE), each of which carries part of the response.

```json
{
  "model": "claude-opus-5-6",
  "max_tokens": 1024,
  "stream": true,
  "messages": [{"role": "user", "content": "Summarize the plot of Hamlet."}]
}
```